Plan mode in the Claude Agent SDK, set in Python with `permission_mode="plan"`, makes a "plan → review → approve → execute" cycle possible. The agent produces a plan and stops without acting, and the plan, once saved to a file, becomes a review artifact that stakeholders can read. The cycle suits high-stakes decisions, for example an organizational restructuring or a major infrastructure change.